Custom `instructions` written for Claude Opus 5.6 or Claude Sonnet 5.6 replace a default prompt that gives three directions, and the new prompt should repeat them. Leave out values that the system prompt or system messages say not to reveal. Keep the rule that protects each value. Allow the summary to include what the user shared. This applies to threshold compaction, the beta `compact_20260112` edit in the Claude Messages API that summarizes older context. A summary can contain confidential values despite these directions, so it should not be shown to end users.